"Under 100 words" and "respond as a table" are instructions that large language models in general follow dependably; both are short, concrete and verifiable. Control loosens when a request is abstract, involves a long reasoning chain or demands native precision. Two failures to watch for are reasoning drift and letter-over-spirit. The Claude Academy course "AI capabilities and limitations" groups all of this under one property, the amount of control that instructions give, and calls it Steerability.